Writing custom auto mode rules in Claude Code replaced the built-in list unless the built-in rules were explicitly kept. Version 2.1.118, released April 23, 2026, offered a way to keep them and add new rules next to them. It worked in three settings: `autoMode.allow`, `autoMode.soft_deny`, and `autoMode.environment`. The entry to include in any of them was this string:

```json
"$defaults"
```